The SumUp plugin for Claude, which helps developers add SumUp payment processing to apps, draws on two resources. It connects to SumUp's MCP (Model Context Protocol) server for live API access, and it bundles detailed reference documentation for 18 integration types. Those types include server SDKs, terminal solutions and online payment options.